"Agents only" was the stated goal, the top quadrant in a four-part framing of AI adoption whose other quadrants are humans only, humans with agents, and agents with humans. When Anthropic's customer case study on Claude Code at Stripe was written, the company was pushing work into the two mixed quadrants, where people and agents operate together. The framing belongs to Scott MacVicar, Stripe's developer infrastructure team lead.